**My agent writes a report, the container exits, and I want the file. How do I get outputs back from a spawned Managed Agents sandbox?**

Mount a host directory at `/workspace`. In a spawn script for self-hosted Claude Managed Agents (beta), which launches one sandbox per session, create a directory named for the session and mount it:

```bash
mkdir -p "/host/outputs/$ANTHROPIC_SESSION_ID"
exec docker run --rm \
  -e ANTHROPIC_SESSION_ID -e ANTHROPIC_WORK_ID \
  -e ANTHROPIC_ENVIRONMENT_ID -e ANTHROPIC_BASE_URL \
  -e ANTHROPIC_WORK_SECRET \
  -v "/host/outputs/$ANTHROPIC_SESSION_ID":/workspace \
  your-image
```

The path `/host/outputs` is your choice. After the sandbox exits, the session's deliverables can be retrieved there. Expect more than the report, since the mount also collects the downloaded `skills/` tree and any intermediate files.